A retired schoolteacher with stiff fingers has been recording his thoughts in a notes app, copying the transcript, and pasting it into Claude on his iPhone. The routine works, but it takes three apps' worth of switching for each question about his family history project.

Claude for iOS has its own dictation feature, as does Claude for Android, so he can speak a prompt directly. The steps are short:

1. Open the app and start a new chat with Claude.
2. Tap the microphone icon, found on the right side of the chat input field. On first use, pick a preferred language.
3. Speak the prompt.
4. Tap the arrow icon to send it.

The spoken prompt then appears as text in the chat window, and Claude writes its reply. All plans include dictation; languages other than English are in beta.